# Decision guide: folder, project, skill or shared skill for a Claude Cowork message sweep

In a message sweep, Claude Cowork reads your unread Slack, Microsoft Teams and Gmail messages, groups them by topic and drafts replies. Several features can preserve parts of that work, and each answers a different need.

**You want to search past sweeps.** Use a working folder. Give Claude access to a notes folder in the Claude desktop app, and each day's sweep is saved there as a file. If you skip this, the sweep stays in the chat.

**You run the sweep every day.** Create a project, so that your list of channels and your preferences for replies remain attached.

**You have rules of your own about what counts.** Make a skill, which is a saved version of the task that runs with your standards. First tell Claude the rules, such as which channels belong in the sweep and which messages to leave out. A few minutes of conversation is enough. Then send:

```text
Make what we've done in this task so far into a skill called /message-sweep.
```

Read through the skill that Claude produces, and save it yourself if Claude has not done so.

**Your teammates watch the same channels.** Share the skill. Because `/message-sweep` contains your channel list and skip rules, colleagues with those channels get a sweep sorted the way yours is.

**Someone new is joining the team.** The shared skill serves here too: the newcomer starts on day one with the watch-list already in place.